Suppose a Claude agent loop needs a larger output token limit partway through, an extra message, a second attempt at a turn, or an adjusted tool result that hasn't yet been sent. These are mid-loop request changes in the SDK tool runner (beta). The token limit can be changed during the loop, while the other three depend on the SDK language. If the history has grown too long, the mechanism to use is compaction.